For participants in Project Glasswing, Anthropic offers a version of the model underlying Claude Fable 5 in which safeguards are lifted in specific areas. That version is named Claude Mythos 5, and it carries the model ID `claude-mythos-5`. The two names refer to one underlying model. They differ in their safeguards and in their audience, since Claude Fable 5 is open to all customers.